The three-way match, as it appears in the sox-testing skill of the finance plugin in Anthropic's knowledge-work-plugins repository, is a comparison of three items: the purchase order (PO), the receipt and the invoice. It is the second of five steps in the skill's Procure to Pay test template, where the wording is "Confirm three-way match (PO, receipt, invoice)". Claude includes this step when it provides pre-built SOX test steps for procurement and accounts payable controls. The skill's workpapers should be reviewed by qualified financial professionals before use in audit documentation.